# Decision guide: which IAM role runs your Claude Managed Agents session on Amazon Bedrock

A session created with `POST /anthropic/v1/sessions` (beta) runs as an IAM role in your account. The `execution_identity` field names it:

```json
"execution_identity": {"type": "aws_role", "role_arn": "<role ARN>"}
```

This role is distinct from the execution role of the sandbox that `environment_id` names. A top-level `role_arn` is the field's older name. Use `execution_identity` in new code, and never send both, since that returns a 400 error.

**If you sign in as an IAM role,** name the role. With neither field present, one of three things can happen: Amazon Bedrock adds a role, the session takes the agent's `execution_identity`, or the request fails with a 400 error. Naming the role is the way to be sure of it.

**If you signed in through an identity provider (`person_actor`),** you cannot name a role, and a request holding either field fails. Omit both and put in `agent` only the ID of an agent that has an `execution_identity`. The session then runs as that agent's role. An agent with no role makes the request fail with a 400 error. Amazon Bedrock can also refuse you every agent operation, including create agent and list agents, so the agent must be created by a caller that signs in as an IAM role, who then gives you its ID.

**In both cases,** the agent may hold a list of allowed roles that no response shows. The session's role must be on that list, even when it is taken from the agent, or creation fails with a 400 error. Switch to a new agent if that happens, because a new agent has no list.